**Q: If I want my agent to run on a recurring schedule, I gather launch-your-agent sets up a cron-style deployment that I can fire by hand first. Is that right?**

That's right. For recurring work, the launch-your-agent skill creates a Claude Managed Agents scheduled deployment, which runs on a cron schedule. The settings live in `deployment.json`, and the skill executes this call:

```
POST /v1/deployments
```

It then tests the deployment with a manual `/run`. A scheduled deployment is one of three options the skill considers for when an agent runs. The other two are an on-demand session and a run triggered by the founder's app. The interview's Q5 decides among them by settling who starts each run.